Render machines at a film post-production house pull container images only from an in-house cache. The pipeline developer who wants Claude to query the shot-tracking tools wonders whether she must request an exception for a public registry.

Installing or upgrading the MCP tunnel stack in Claude Enterprise allows either source. Helm, cluster nodes, and Docker connect on 443 TCP to `us-docker.pkg.dev` or to your own registry mirror. This connection is used during install and upgrade, so she allows outbound 443 TCP from those machines to the studio's mirror.

The mirror option covers that one connection. Verification with cosign before an install or upgrade has its own destinations, `us-docker.pkg.dev` and `tuf-repo-cdn.sigstore.dev`, also on 443 TCP. The running tunnel client still needs `elm.relay.anthropic.com` and `maple.relay.anthropic.com`.